**How the delivery of `bootstrapUrl` sets the consent default**

`bootstrapUrl` is the Claude Desktop key that points the app at an organization's bootstrap server, and the way it reached the device determines whether the consent dialog appears. When it comes through machine-scoped device management (`HKLM` policy on Windows, a configuration profile on macOS, `/etc/claude-desktop` on Linux), delivered values are trusted without prompting by default, because the admin already made a device-level decision. When it is read from a local configuration file or from user-scope registry policy, the dialog is shown by default. The `trustBootstrapDelivery` key can override either default.